Halfway through preparing for a board meeting, a general counsel at a logistics company types "remediation status" and wonders whether the Regulatory Counsel plugin (regulatory-legal, in Anthropic's claude-for-legal GitHub repository) has anything built for that request.

It does. The plugin's `gaps` skill, which tracks gaps that were flagged and remain open, is meant for when a user asks "what gaps are open", "gap tracker" or "remediation status". It is also meant for a user who wants to close a tracked gap or risk-accept one. A single optional argument selects between those actions:

```
argument-hint: "[optional: --close GAP-ID | --accept GAP-ID]"
```

The general counsel needs no argument to ask about status. If he later wants to act on one item, he adds `--close` or `--accept` followed by that gap's ID.